Teaching AI Fluency on Claude Academy is aimed at three groups: faculty, instructional designers, and educational leaders. Participants apply the 4D AI Fluency Framework to their own teaching practice. They learn to use AI as a thinking partner to enhance course design, create coherent learning materials, and develop authentic assessments, while modeling responsible AI collaboration for their students.